**Choosing how many organizations a Claude compliance key covers**

In a parent organization with several child organizations on Claude Enterprise, a key may need to reach all of them or just one. The Primary Owner can issue either kind, picking parent-wide or single-organization scope for each key while creating it. A key from an Owner reaches no further than the organization that Owner belongs to. These are the access keys for the Compliance API, which the Primary Owner is also responsible for turning on.